**How wide a net to cast for powerful plugins**

Some security teams care mainly about plugins that declare an MCP server or a CLI. Others also want plugins with hooks, plugins the server left unclassified, and any category added in the future. The Claude Enterprise Plugins API serves both through one field. The first team flags `reach` equal to `remote`. The second flags `reach` not equal to `contained`, catching `privileged` and `null` too. Neither team should fully trust the result for older versions, whose stored value may be lower than their actual reach.